The Bondery plugin for Claude, a personal relationship manager, is made up of one connection and six skills. The connection, also named Bondery, connects to api.usebondery.com. The six skills are catch-up, get-to-know, onboarding, reach-out, remember and share-person, and all of them appear under "What's included" on the plugin's Claude marketplace listing.